On Friday afternoon an electrician wants his late-payment reminders ready, but the payment service rejects even a one-week lookup. He asks what happens next. The invoice-chase skill in Anthropic's small-business plugin sets out two steps for PayPal's 429 rate limit error. If a 7-day query returns 429, it tells Claude to retry immediately with a 3-day window, because a narrower window reduces the response payload and usually succeeds.

Should the 3-day retry also return 429, Claude is told to skip the PayPal cross-reference for that run entirely, flag every customer in the batch as "PayPal unavailable — verify manually" in the summary table, and proceed with QuickBooks-only scoring. The caveat must not be silently dropped, since the owner needs to know the cross-reference was skipped before approving any sends.